`googleAuth` and `authClient` are options of the TypeScript `AnthropicGoogleCloud` client in `@anthropic-ai/google-cloud-sdk`, the SDK for Claude Models on Google Cloud (Anthropic managed). They accept a `GoogleAuth` or `AuthClient` from `google-auth-library`, which overrides the default Google credential chain. Impersonated credentials are one reason to do so.

```ts
import { AnthropicGoogleCloud } from '@anthropic-ai/google-cloud-sdk';
import { GoogleAuth } from 'google-auth-library';

const client = new AnthropicGoogleCloud({
  project: 'my-gcp-project',
  workspaceId: 'wrkspc_...',
  googleAuth: new GoogleAuth({ scopes: 'https://www.googleapis.com/auth/cloud-platform' }),
});
```